Copying entire C# files back into a project by hand was workable for self-contained problems, but Brendan MacLean found it "very laborious" once changes grew more incremental. Every session seemed to begin from zero, with no understanding of what Skyline was, how its components related or what 17 years of development had established. This was his experience in early experiments using Claude.ai in the browser on Skyline, the MacCoss Lab's protein analysis software.